A recipe site uses Claude to turn readers' messy notes into tidy ingredient lines. Its developer pasted sample conversions right after the instructions with only blank lines between them, and nothing marks where the rules end and the samples begin.

When prompting current Claude models, which include Claude 4.6 and later models and Claude Haiku 4.5, wrap each example in `<example>` tags and put multiple examples inside `<examples>` tags. That structure lets Claude distinguish the examples from the instructions.

```xml
Convert each note into a clean ingredient line.

<examples>
  <example>
    Note: couple big spoons of butter, melted
    Line: 2 tablespoons butter, melted
  </example>
  <example>
    Note: onion (one, chopped small)
    Line: 1 onion, finely chopped
  </example>
  <example>
    Note: salt, however much you like
    Line: Salt, to taste
  </example>
</examples>
```

The singular tag marks one sample, and the plural tag holds the whole set.